"In order to access this model, your organization or workspace must have data retention enabled." That message, inside a `400 invalid_request_error` from the Claude API, points at account configuration and can appear on a request whose JSON is flawless. Mythos 5, 5.1 and 5.2 and Fable 5, 5.1 and 5.2 return it on every call when retention is below the required 30 days, which includes zero data retention (ZDR). Debugging should begin with the retention setting of the organization or workspace. Express authorization from Anthropic is the only way to use ZDR with these models.